**Deciding which templates a server should offer**

The subject matter of a Model Context Protocol (MCP) server is the best guide to the ready-made instructions it should include. Report generation and visualization suit a server built for data analysis, while summarizing, analyzing and formatting suit one that manages documents. Tailoring the set to the server's own field in this way is how MCP prompts perform best.